The post-meeting and onboarding skills of Claude for Financial Advisors each consult provider folders, the per-provider notes under `providers/`. Post-meeting reads a research provider's folder before its one search for the piece that a meeting's action item names. Onboarding reads the folder of each system the advisor has just connected, looking for an example to show a new advisor that needs no client data, such as `providers/cais/new-advisor-example.md`.